**Q: My team's tickets are small and tightly specified. I'm counting on Claude Opus 5.5 finishing them in fewer turns than Opus 5. Fair assumption?**

Probably not for that kind of work. In "The cost of a task on Opus 5.5," Addy compared Claude Opus 5.5 with Opus 5 and wrote: "On a well-scoped task, both models finish in about the same number of turns, and the price cut is all you get. The gap should be biggest on open-ended tasks, where a model can spend many turns on the wrong idea. No single number holds for every codebase, so measure it." For tightly specified tickets, expect the lower price, and check turn counts in your own codebase.